To send a secret token to an HTTP or WebSocket Model Context Protocol (MCP) server from a Claude Code plugin, the user first sets it in an environment variable:

```bash
export API_TOKEN="your-secret-token-here"
```

The server entry then refers to that variable in its headers:

```json
"headers": {
  "Authorization": "Bearer ${API_TOKEN}"
}
```

This pattern is Bearer token authentication, which the authentication reference in the plugin-dev toolkit's mcp-integration skill calls the most common for those two server types.